**One line of the list won't import**

Farah administers Claude Enterprise for an international nonprofit. She loads program names as selectable labels. "Water, sanitation phase 2" goes in fine, but an entry with a combined emoji is refused.

Values for Claude tags, the codes or names stored under a category such as `cost_code`, can be up to 256 characters long and can include spaces and commas. Values that rely on invisible characters are rejected, including combined emoji and some Persian or Sinhala words. Farah can replace the refused entry with a plain code or another spelling, then add it by opening the tag on the Tags page and clicking "Add values" or "Import CSV."

Tag names and values are visible to all users in the organization, so sensitive information should stay out of them.